Farah maintains a monorepo where each service needs different environment values. She keeps one hand-written setup script for Claude Code and edits it whenever work moves to another folder, which she forgets to do about half the time.

Claude Code's `CLAUDE_ENV_FILE` does not have to be a fixed, hand-maintained file. It is the path to a shell script whose contents Claude Code runs before each Bash command in the same shell process, so exports in it are visible to the command. Hooks, the commands Claude Code runs at particular events, can populate that script dynamically. Four hook types do so: SessionStart, Setup, CwdChanged, and FileChanged.

For Farah, a CwdChanged hook matches the problem of moving between service folders. The `export` lines that a hook places in the file run ahead of the Bash commands that come afterward, so those commands see the values.